**Q: I assumed Zoom's `room:read:master` scope would let me read everything about a sub account's rooms. Is that right?**

No. Its description reads "View sub account's Zoom Rooms information", but the classic OAuth scopes reference in the Zoom plugin (anthropics/knowledge-work-plugins) associates it with one API only: List Digital Signage library playlist published rooms. It sits in the Rooms Web category beside `room:write:master`, described as "Manage sub account's Zoom Rooms information". That write scope is also narrow, with four associated APIs: Update Digital Signage library playlist published rooms, Add a digital signage image or video, Update a Digital Signage image or video file, and Delete a Digital Signage content item.